**`"onFailure": "block"` on `mcp_tool` hooks in Claude Code**

`"onFailure": "block"` is a hook option that makes a hook block the action when the hook's own call fails. Claude Code 2.1.328, released November 19, 2026, added it for `mcp_tool` hooks (MCP tool hooks). Command hooks and HTTP hooks already accepted the option before that version.

```json
"onFailure": "block"
```